The ppt-template-creator skill in Anthropic's anthropics/financial-services repository produces a SKILL.md whose Filling Content section opens with a rule: "Do NOT add manual bullet characters". The stated reason is that the slide master handles formatting. Text therefore goes in without bullet symbols, and the accompanying python-pptx code pairs each line with a paragraph level, 0 for a header and 1 for a bullet.

```python
content = [
    ("Section Header", 0),
    ("First bullet point", 1),
    ("Second bullet point", 1),
]
```